A developer may notice that the agent opens project files freely but stops to ask before it changes one, runs a shell command, or reaches beyond the working directory. That split is how Claude Code's permission prompts are designed: reads within the working directory need no approval, while edits, commands and anything located outside the directory are gated. The answer to "Can it see my whole repo?" is therefore that Claude Code sees whatever it has been given access to.